Size limits on the settings of a Claude OpenTelemetry destination, the OTLP endpoint and headers that the Claude API uses to deliver spans, are as follows:

| Setting | Limit |
| --- | --- |
| Endpoint URL | 2,048 characters |
| Request headers | 20 |
| One header name | 128 bytes |
| One header value | 4,096 bytes |
| All names and values together | 16,384 bytes |

The URL is measured in characters, and header lengths are measured in bytes.